When Claude needs to list the portals in Zoho Projects or look up the details of one, it has two tools for the job. Listing is handled by `getAllPortals`, and the detail lookup by `getPortalDetails`. These two are the portal tools of the Zoho Projects plugin in the Claude marketplace, whose 22 other MCP (Model Context Protocol) tools deal with projects, task lists, tasks and phases.